On starting, the policy-monitor skill of the privacy-legal plugin (anthropics/claude-for-legal) has Claude read three parts of the plugin's config CLAUDE.md. `## Regulatory footprint`, under `## Who we are`, lists the regimes in scope, such as GDPR, CCPA / CPRA and other state consumer privacy laws, GLBA, HIPAA, FERPA, COPPA, VPPA and CPNI. `## Privacy policy commitments` holds the commitments extracted from the published policy. `## Outputs` gives the outputs folder path, policy document location and last sweep date. The skill treats the recorded commitments as a summary and the actual policy document as authoritative for suggesting edits.